**Worked example: reviewing a long/short portfolio with Omega Point in Claude**

Consider a portfolio manager who runs a long/short portfolio and has added the Omega Point connector to Claude. Omega Point is an investment intelligence platform, and the connector lets Claude reason directly over the manager's portfolio using the same risk and performance analytics that run behind Omega Point's institutional dashboards.

The manager opens with this request: "Break down my return and risk by factor and by sector." It falls under performance and risk attribution, which decomposes return and risk by factor, sector, theme, macro and crowding. Long/short is one of three portfolio types that the capability supports, the others being long-only and market-neutral. A follow-up could ask for the theme, macro or crowding breakdown.

Suppose the manager is uneasy about one factor in the result and asks, "What could hedge this factor?" The factor hedge finder corresponds to that question. It is one of four capabilities that Omega Point groups as deeper analysis, together with historical stress tests, earned-vs-bought analysis and risk-model evaluation. A closing request to "run a historical stress test on the portfolio" draws on the same group.

Omega Point's claim for exchanges like this one is that the analytics are grounded in live positions and today's market rather than the model's best guess. The company also states that it never trains models on its customers' data and that it holds SOC 2 Type II certification.